The `dependencies` array in a Claude Code plugin's `plugin.json` lists other plugins from the same marketplace that need to be enabled for this one. An entry takes one of two forms: a bare plugin name, or an object with a semver `version` range. When a user installs the plugin, Claude Code also installs and enables each dependency. This fragment uses a bare name:

```json
"dependencies": ["deploy-helper"]
```